**Symptom-free audit: four places to inspect in a GKE setup for the Claude API**

This audit applies to a Google Kubernetes Engine (GKE) workload that calls the Claude API through Workload Identity Federation using Google-signed identity tokens.

**The cluster and manifest.** GKE Workload Identity must be enabled on the cluster. The manifest should declare `apiVersion: v1` and `kind: ServiceAccount`, with a `metadata.name` such as `inference-worker` and a `metadata.namespace` such as `prod`. The binding itself is the annotation `iam.gke.io/gcp-service-account: inference-worker@my-project.iam.gserviceaccount.com`.

**The token request.** Look at both query parameters sent to the metadata server. `audience` should carry the value registered on the Anthropic side, `https://api.anthropic.com`. `format=full` should be present so that the response includes the `email` claim, which the federation rule should match.

**The issuer.** No GKE-specific Anthropic configuration is expected here. After the binding, the GKE metadata server returns a token whose issuer (`https://accounts.google.com`), `email` claim and fetch URL are those of Cloud Run and Compute Engine.

**The rule's scope.** If access is meant for one cluster or node pool, read the federation rule's `condition` matcher. It contains a Common Expression Language (CEL) expression in which token claims appear under `claims.`, for example:

```text
claims.google.compute_engine.project_id == "my-project"
```

The `google.compute_engine.*` claims used for this scoping come with a `format=full` GKE token, so this check depends on the token request above.